# Architecture decision record: strict tools for a warehouse assistant

**Context.** The assistant calls inventory tools, and malformed arguments break them. Strict tool use, set with `strict: true` on a tool, is the part of Claude's structured outputs that guarantees schema validation on tool names and inputs. Responses will be streamed.

**Decision 1: build on the Messages API.** Managed Agents doesn't provide structured outputs. The Messages API does, for all Claude models, on the Claude API, Microsoft Foundry, Claude Platform on AWS, Amazon Bedrock, Amazon Bedrock (bedrock-runtime), and Claude Models on Google Cloud, whether Anthropic managed or Google managed.

**Decision 2: accept both input timings.** A streamed strict tool call may reveal its parameters singly, or hand over the whole input at the end of the call. The interface shows parameters when they come early and a neutral waiting state when they don't.

**Decision 3: gate execution on the stop reason.** No tool runs until the client has inspected the stop reason, which a stream reports in its `message_delta` event. A refusal or the token limit can end a response early.

**Decision 4: allow for silence.** Long pauses are filled with `ping` events that can come 30 seconds apart. Idle timeouts in the client are configured higher than 30 seconds.

**Noted property.** Strict tools go through the same grammar pipeline as JSON outputs (`output_config.format`). Their zero data retention (ZDR) status matches: eligibility is qualified, restrictions apply to Covered Models, and the JSON schema stays cached for up to 24 hours from its last use.